A prompt can fix what an API returns by including the JSON itself. For a failed request, one example supplies this shape, in which `details` is an array pairing each `field` with a `message`:

```
{
  "success": false,
  "error": {
    "code": "VALIDATION_ERROR",
    "message": "Invalid input provided",
    "details": [
      {
        "field": "email",
        "message": "Email format is invalid"
      }
    ]
  }
}
```

Its counterpart for successful requests has three keys: `"success": true`, `data` and `message`. Both shapes are given to Claude Code in the sample user-management REST API prompt in Anthropic's guide "Scaling agentic coding across your organization".